**Fields of a plugin marketplace object**

The plugin marketplace object returned by List Plugin Marketplaces, in the Plugins API for Claude Enterprise organizations, has ten fields, and its `type` is always `"plugin_marketplace"`. This shortened object shows three of them:

```json
{
  "id": "marketplace_01HxQ3v9KpZ2mTn8RwLc4Ys7",
  "name": "engineering-tools",
  "type": "plugin_marketplace"
}
```

The full set is `id`, `created_at`, `default_installation_preference`, `last_sync_ended_at`, `last_sync_read_sha`, `name`, `owner`, `source`, `sync_status` and `type`. These objects are the items of the response's `data` array.